`rerank-3` and `rerank-3-lite` are the newer pair of rerankers from Voyage AI by MongoDB, models that rank a list of documents by relevance to a query through `rerank()`. `rerank-3` has the highest accuracy and is recommended for most applications; `rerank-2.5` is its previous generation. `rerank-3-lite` is optimized for latency and cost, and its previous generation is `rerank-2.5-lite`. Claude developers use them as third-party models, separate from anything Anthropic provides.